**`createUser` and `updateUser` in the Zoom GraphQL API**

`createUser(input: $input)` and `updateUser(id: $userId, input: $input)` are the two mutation examples that the partner-built Zoom plugin, in Anthropic's knowledge-work-plugins repository, gives for the beta Zoom GraphQL API. The first takes an input of type `UserCreateInput!`, and the second takes `UserUpdateInput!`. The sample variables for creating a user set `action` to `"CUST_CREATE"` and supply a `userInfo` object:

```json
{
  "input": {
    "action": "CUST_CREATE",
    "userInfo": {
      "email": "newuser@example.com",
      "firstName": "John",
      "lastName": "Doe",
      "type": "BASIC"
    }
  }
}
```